Before a two-week data migration, a database administrator named Oleg wants to know whether his company login will outlast the project. He has been guessing from the day he remembers signing in. A scripted job also depends on that login.

His company manages Claude Code through the Enterprise Admin Console, where an organization sign-in lasts up to about a month. To check the end date, Oleg runs this in his terminal:

```bash
claude auth status --text
```

A job that uses the Agent SDK or JSON output can read the date from `credential_expires_at` in any result message.

If the date falls inside the migration, he doesn't have to wait for the sign-in to end. He runs `claude auth login` beforehand and selects the organization. That matters for the job, which can't start Claude Code under his sign-in once it has ended.